Default fast mode rate limits exist for some Claude models and the usage tiers that qualify. Where one applies, an organization doesn't need to request fast mode access for that model. Fast mode is the Claude API setting `speed: "fast"`. An organization's limits appear on the Rate limits page of the Claude Console (`platform.claude.com/spending/rate-limits`), and the `anthropic-fast-*` response headers track usage against them.